**Q: It's a desktop app, so can't I just bundle my Zoom SDK secret in the macOS client and skip the server round trip?**

The Zoom plugin in Anthropic's knowledge-work-plugins repository advises against that. The first guardrail in its macOS Join/Start Pattern for the Meeting SDK is "Keep SDK secret off client."

Both flows in the pattern fit that rule, because each takes its signature from the backend. An attendee's app gets a short-lived signature from the backend as its first step, before it initializes and authenticates the SDK. For a host, the backend provides a role-aware signature together with the host's `ZAK` token. In either case the macOS client receives a signature and does not hold the SDK secret.